Prompt caching, which caches frequently used context between Claude API calls, is priced on two things: the number of input tokens cached and how often that content is used. In the beta announcement for Claude 3.5 Sonnet, Claude 3 Opus and Claude 3 Haiku, Anthropic said writing to the cache cost 25% more than the model's base input token price and reading cached content cost 10% of that price. Cache read pricing differs by model, so the 10% figure does not apply to every model.